**Q: Which IP ranges count as "private" when Claude Code logs in to a Claude apps gateway?**

Claude Code's `/login` checks where the gateway's hostname or IP address resolves, and it must resolve only to private addresses. These ranges qualify:

- RFC 1918 ranges
- link-local ranges
- CGNAT, `100.64.0.0/10`
- IPv6 ULA, `fc00::/7`
- loopback

The word "only" matters: a hostname that also resolves to a public address doesn't meet the requirement.

Some organizations number their internal network from public IPv4 space that they own. If that describes yours, declare those blocks, and `/login` will accept a Claude apps gateway (the self-hosted service between Claude Code and your model provider) at an address inside them.